**Linking AWS for the Cyber Verification Program**

AWS linking in Anthropic's Verification Portal connects an AWS account for a Cyber Verification Program (CVP) application. On the Linked accounts page, the applicant enters the 12-digit account ID. The setup step is to create the verification role, using either the portal's launch link or its command. Order matters: link Claude Platform on AWS before Amazon Bedrock. Bedrock applies only to users with a data retention exemption that covers CVP.